**I came across something called CodSpeed while browsing Claude plugins. What is it, and is it one of Anthropic's own?**

CodSpeed is a plugin listed in the Claude marketplace, at claude.com/marketplace/plugins/codspeed. The listing credits it as made by CodSpeed, so the plugin and its maker share a name, and Anthropic is not the maker shown there.

As for what it is, the listing describes CodSpeed as "the all-in-one performance testing toolkit." That phrase is the listing's own description of the product. The same listing ties the plugin to performance work: looking at benchmarking results, flamegraphs, and performance comparisons, and giving Claude profiling context through the CodSpeed MCP server.